# Troubleshooting: why did my Claude API response stop there?

Check the response's `stop_reason` field first. Two request parameters can end generation: `max_tokens` stops it at a token count, while `stop_sequences`, its content-aware counterpart, stops it when one of your chosen strings appears in the output.

**Symptom: the text breaks off mid-thought and `stop_reason` is `max_tokens`.**
The response hit the ceiling, a value that the model never sees. If you wanted a shorter answer, describe its format in the prompt. The August 2026 Claude Cookbook cost optimization demo, run on its default Opus model, sent two calls with the same system prompt and `max_tokens=4096`. The open-ended request for a detailed adjudication memo used 4,096 output tokens and cost $0.1585. The request that dictated a one-line format used 61 and cost $0.0580, or 63% less.

**Symptom: the response is very short and `stop_reason` is `stop_sequence`.**
A string that you registered in `stop_sequences` halted generation. If that string is a sentinel, a marker such as `<CANNOT_REVIEW>` that the model was told to emit on failure, the sentinel fired as intended. Inspect the input, since the model judged that it couldn't proceed.

**Symptom: bad input yields paragraphs explaining why the task is impossible.**
Those explanation tokens are avoidable. The fix has two halves, and they must use the same string. Instruct the model to output the sentinel as soon as it sees that it can't go on, and list that sentinel as a stop sequence so that generation ends at once.

```python
# Anthropic Python SDK, r = client.messages.create(...)
if r.stop_reason == "stop_sequence":
    print("registered string halted generation")
elif r.stop_reason == "max_tokens":
    print("ceiling reached")
```